A recipe app lets users type what is in their fridge, and Claude calls a `find_recipes` function whose arguments must have the right types. The developer knows that enforcing a parameter format involves some caching, and wonders whether users' messages and Claude's replies are kept along with it.

With strict tool use on Claude Platform (`strict: true` on a tool definition, which makes Claude's tool inputs follow the tool's JSON Schema), prompts and responses are not retained beyond the API response. The item that gets cached is the tool schema.

There are exceptions to that rule for prompts and responses. They can be retained when a model's own data retention requirements apply, or where retention is needed to comply with law or to combat misuse. The developer should therefore check whether the chosen model has data retention requirements of its own.